If Claude's PR Steward halts on a pull request from a listed bot and leaves a comment saying that the pull request's limit was reached, anyone with write access can restart it, and the whole amount becomes available again. The total spent may be above the configured figure, since the stop can come after the limit is passed. The figure involved is the pull request's own spending limit, $10 by default and adjustable in `.claude/skills/steward/SKILL.md` with `max_usd_per_pr`.